**Self-test: diagnose four Claude API tool use problems**

Decide on a cause and a fix for each case before reading its answer.

**Case 1.** A team merged two tool lists into one. A tool from the second list has not been called by Claude since.

*Answer:* Suspect a tool name collision or a schema that is too generic. Search the combined list for duplicate names, then add `input_examples` so that the tool's purpose is concrete.

**Case 2.** A tool call includes a `currency` argument, although the schema defines no such parameter and strict mode is off.

*Answer:* Over-generation without strict mode is the likely cause. Set `strict: true` on the tool, which is an option only when the schema lies in strict mode's supported subset.

**Case 3.** With strict mode on, a tool whose `pattern` is `^(.)\1$` makes the request fail. Which error appears?

*Answer:* `Unsupported regex feature in pattern field: ...`, where `...` is variable text. The `\1` is a backreference, which strict mode can't compile. Word boundaries and large `{n,m}` ranges fall in the same group. Simplify the pattern.

**Case 4.** An app on a model with preserved thinking rewrites its system prompt in the middle of a conversation and sends the earlier thinking blocks back with the history.

*Answer:* Expect `The block is bound to a different conversation`. Changing the tools, or a message that precedes the block, has the same effect as changing the system prompt. To rescue the conversation, drop the thinking blocks that are now invalid. To stop the error from recurring, append updates and leave what was already sent as it was.